**Q: So the toolchain check in code-modernization's preflight is basically compiling one file to see that the compiler works?**

That is only the first level. Check 3b of `modernize-preflight` is an escalating smoke test run on your actual code.

Level 1, for any stack, syntax-compiles one representative file with something like `cobc -fsyntax-only`, `javac` or `gcc -fsyntax-only`. It catches missing copybooks and includes, dialect flags, and fixed versus free format.

Level 2 applies to any stack with a build system. Claude restores and builds one whole small project the way the CI definition says CI does. The command's reason is that a one-file compile misses private feeds, code generation, shared props and pinned SDKs, which is where large codebases hide their surprises.